Writing clubs share a fan-fiction drafting tool, and its developer wants to lock a club's workspace automatically whenever that club has been restricted or banned. The tool calls Amazon Bedrock, and the developer intends to keep the customer records in the company's Claude Platform on AWS organization because it already exists.

The records are user profiles, and their enforcement fields are the ones that report restrictions and bans. On Claude Platform on AWS, those fields don't always report them, so an automatic lock that reads only those fields could miss a case. The caveat follows the profiles. Amazon Bedrock and Claude Models on Google Cloud (Google managed) both allow profiles to be created on Claude Platform on AWS instead of in a Claude API organization, and the same gap applies then. The developer should weigh this before linking AWS accounts, which can't be unlinked without the account team.